`anthropic.ToolParam` is the struct that defines a tool for a manual tool loop (one where your code runs the tools itself) on the Claude Messages API, using the Anthropic Go SDK (`github.com/anthropics/anthropic-sdk-go/v2`). It carries a `Name`, a `Description` built with `anthropic.String`, and an `InputSchema` of type `anthropic.ToolInputSchemaParam`. The schema's `Properties` field takes a plain `map[string]any`, so no struct tags are involved.

```go
addTool := anthropic.ToolParam{
    Name:        "add",
    Description: anthropic.String("Add two integers"),
    InputSchema: anthropic.ToolInputSchemaParam{
        Properties: map[string]any{
            "a": map[string]any{"type": "integer"},
            "b": map[string]any{"type": "integer"},
        },
    },
}
```